If a participant's pre-existing condition gets worse during a trial, the worsening is treated as an adverse event. A link to treatment is not needed: any untoward medical occurrence in someone given a pharmaceutical product or medical device qualifies, including unfavorable signs, symptoms or disease that are temporally associated with intervention use. The clinical-trial-protocol skill in Anthropic's life-sciences repository presents this as the ICH-GCP definition of an adverse event, for use in subsection 8.3.1.